**A user closed our app on Friday evening halfway through a long Claude answer. Can we pick it up on Monday with the token we saved?**

No. In Resumable Messages (a Claude API beta, header `resumption-2026-10-08`), a normal resumption token expires 24 hours after the response that returned it, so Friday's token is dead well before Monday.

Inside that window, who sends the token matters too: only the organization and workspace that received it can use it. On Amazon Bedrock (`bedrock-mantle` and `bedrock-runtime`) the AWS account fills that role, and on Claude Models on Google Cloud (Google managed) the Google Cloud project does. One token type, `available_on_other_model`, is much shorter-lived and expires after 5 minutes.